**`organization_ids[]` and its companion grouping**

`organization_ids[]` restricts a report from Claude's beta Usage and Cost Analytics API to the child organizations whose IDs are listed, a child being an organization linked under a parent. An ID that belongs to none of the parent's children simply matches nothing. The companion parameter, `group_by[]=organization_id`, replaces the default cross-organization sum with separate rows for each child. Only a key belonging to the parent organization can use either one.